**Q: I saw something called Frontend Design mentioned for Claude. What is it, and do many people use it?**

Frontend Design is a plugin listed in the Claude marketplace, at claude.com/marketplace/plugins/frontend-design. Its one-line description reads "Frontend design skill for UI/UX implementation", meaning that it gives Claude a skill for building user interfaces (UI) and the user experience (UX) around them. On popularity, the marketplace listing for Frontend Design showed an install count of 1,134,112. That figure is what the listing displayed when it was read. The listing also carries a link to view the plugin's source.